The owner of a bicycle repair shop wants customers to get a text when their bike is ready. He has a nephew who can write the code, but neither of them knows the technical vocabulary for what they need.

With Jentic, a listing in the Claude marketplace for finding APIs, they do not need the jargon. The user describes what they are building in plain language, and Jentic returns the APIs that fit. Each result comes with three practical details: its endpoints (the addresses a program calls), its auth (how a program proves it is allowed to call), and its rate limits (how many calls are permitted in a given time). The shop owner can type a sentence about texting customers after a repair, and his nephew gets those details to start building from.